An office manager at a design studio spent her Fridays retyping bills and her Mondays juggling calendars, and she wanted concrete examples before asking for a developer's time. Anthropic's May 30, 2024 announcement of tool use, which lets the Claude 3 models interact with external tools and APIs, supplied several. One was pulling names, dates, and amounts from invoices to reduce manual data entry. Another was using multiple fast Claude subagents to find the optimal meeting time based on attendee availability. Anthropic also described letting teams self-serve common actions such as "cancel subscription" with simple commands, answering customer inquiries in support chatbots by searching databases or using web APIs, and saving time and minimizing errors in data entry or file management. The invoice and meeting examples matched her two chores.